**Timeline: Zoom's 2026 token enforcement for Meeting SDK apps**

The partner-built Zoom plugin in the `anthropics/knowledge-work-plugins` repository includes a troubleshooting guide written for Zoom Windows Meeting SDK v6.7.2.26830. The guide records two enforcement dates in 2026. Both concern OBF and ZAK tokens, the two token types that it names for an app joining a meeting non-anonymously.

**February 7, 2026.** OBF tokens must be valid from this date. The guide defines valid as well-formed and not expired.

**March 2, 2026.** Anonymous joins are no longer allowed from this date, and an app must provide a valid OBF or ZAK token.

Three error codes are grouped with these dates as the OBF/anonymous join errors:

- **504**, `MEETING_FAIL_APP_CAN_NOT_ANONYMOUS_JOIN_MEETING`, reports that anonymous joins are not allowed. The app has to supply either a ZAK token or an OBF token.
- **503**, `MEETING_FAIL_USER_LEVEL_TOKEN_NOT_HAVE_HOST_ZAK_OBF`, concerns raw data. To access raw data with a privilege token, the app must also provide an OBF token that the host has authorized.
- **6603**, `RESULT_UNKNOWN_ERROR`, has a generic name but a specific description: the account is blocking the Meeting SDK application.

The token requirement differs between the first two codes. Error 504 is described with a choice of ZAK or OBF, while the description of 503 asks for a host-authorized OBF token in addition to the privilege token.